# What counts as a hook failure in Claude Code

In Claude Code, `"onFailure": "block"` makes a failing hook block its action instead of letting it proceed. It applies to `command` and `http` hooks from v2.1.295 and to `mcp_tool` hooks from v2.1.328. The conditions that count as failure depend partly on the hook type.

| Hook type | Counts as a failure |
| :- | :- |
| `command` | The hook can't start, such as when its script or executable is missing |
| `command` | The exit code is anything but 0 or 2 |
| `http` | The connection fails |
| `http` | The response status is outside 2xx |
| `http` | The status is 2xx, but the body is neither empty nor a JSON object |
| `mcp_tool` | The MCP server isn't connected |
| `mcp_tool` | The tool returns an error |
| Any of the three | The hook reaches its `timeout` |
| Any of the three | The JSON output can't be parsed or fails schema validation |

Three cases need more detail.

**Exit code against printed JSON.** A command hook that prints an allowing decision such as `permissionDecision: "allow"` but exits with a code other than 0 or 2 has failed. A JSON decision has to come with exit code 0.

**Plain text.** Ordinary text on a command hook's stdout is not a failure. An HTTP hook is stricter, because a plain-text 2xx body is neither empty nor a JSON object.

**MCP answers.** When `"block"` is set on an event such as `PreToolUse` or `UserPromptSubmit`, an `mcp_tool` hook's non-empty answer also counts as a failure, with two exceptions: `{}`, and JSON that sets a hook output field other than `reason`.

If you use Code Mode, timeouts on `PreToolUse` work differently.